Students at a coding bootcamp each write their own scripts against the school's LiteLLM proxy, using its OpenAI-format `/chat/completions` route to reach Claude. On the hardest algorithm exercises their streams time out, and the instructor doesn't want to ask sixty people to edit their code.

The proxy can be changed instead. The Claude API sends empty events to keep a stream open while Claude thinks, but LiteLLM's OpenAI-format routes discard them, so long thinking can trip a timeout even if no reasoning summary is displayed. The keepalive setting goes in the proxy's configuration file:

```yaml
litellm_settings:
  sse_keepalive_ping_interval_seconds: 15
```

The key is `sse_keepalive_ping_interval_seconds`, its value is `15`, and it sits under `litellm_settings`. It applies to a LiteLLM proxy. The other two fixes, either of which works alone, are raising the client's timeout and using LiteLLM's `/v1/messages` route.